When a Terraform configuration needs a Claude Tag Bundle's name, it can rely on `display_name`, which is always set, while the purpose text in `description` is null for a Bundle without one. The creation time comes from `created_at` and the time of the most recent change from `updated_at`. Together with `id` and `instructions`, these make up the read-only String attributes that the Anthropic Terraform provider exposes through `anthropic_beta_claude_tag_bundle`.